# Help-desk note: Claude Code tickets that mention the organization

When a user forwards a Claude Code message that refers to their organization, sort it into one of the groups below. Except for errors printed by a launching program, Claude Code errors apply equally to the CLI, the Desktop app and cloud sessions.

**Access is blocked.** Two messages report a disabled organization: `This organization has been disabled` and `Your ANTHROPIC_API_KEY belongs to a disabled organization`. Two report a disabled access method: `Your organization has disabled API key authentication` and `Your organization has disabled Claude subscription access`. One reports the product itself: `Claude Code has been disabled for your organization`. File all five as authentication errors.

**A feature is off.** `Scheduled tasks are off for your organization` and `Routines are off for your organization` also fall under authentication, despite naming features.

**Settings or sign-in need attention.** The authentication category further includes `Your organization's settings need an update`, `Couldn't load your organization's settings. Check your connection` and `Restart Claude Code to finish signing in`.

**Remote Control is unavailable for a non-policy reason.** `Remote Control is only available when using Claude via api.anthropic.com` is an authentication error as well. It appears when the user isn't using Claude through api.anthropic.com, the only route on which Remote Control works.

**The ticket lacks detail.** A Remote Control session may show only `Claude Code stopped because of a problem with your sign-in or organization settings`. Ask the user to open the terminal running `claude remote-control` and send the error printed after `Session failed:`, which is where the problem can be found.